**Joining Security posture results to Activity Feed events on `organization_id` returns nothing**

*Both Compliance API payloads have that field, so why is my join empty?*

The names match but the values don't. The activity's own `organization_id` carries the `org_` prefix. The Security posture endpoint's `organization_id` corresponds to the activity's `organization_uuid`, so join on that.

For the control, `controls[].id` in the response is the same identifier as `control` in the activity. One exception applies: an activity naming `mdm_cowork_required_organization` counts for `mdm_chat_required_organization`.

Where the response shows the attestation, `attestation.attested_at` is the same time as the `created_at` of the newest `attested`, `changed`, or `renewed` activity. Parse both values and compare them as times, not as strings.